The string form of `agent` in a Claude Managed Agents (beta) CreateSession body is shorthand. Writing only the agent's ID selects the latest version of that agent:

```json
{ "agent": "agent_abc123", "environment_id": "env_abc123" }
```

The field is required, and it also accepts an object of the shape `{type: "agent", id, version}`. That object is the form for choosing a particular version, since a plain ID string carries no version number.